Some support questions have one definitive answer, others call for several perspectives, and some are still having their scope defined. These are labeled factual, contextual and exploratory. Answers also go to different readers: the internal team, the customer or leadership. Working out the kind of question and its audience ahead of the search is what Anthropic's customer-research skill, in the customer-support plugin, asks of Claude so that it knows what it is looking for.